**Question:** I'm new to the Claude API. I need responses that always match my schema, and separately my tool calls need valid arguments. Are those two different features?

**Answer:** Both needs fall under one Claude API feature, structured outputs, which provides guaranteed schema conformance for Claude's responses. It comes in two forms:

- **JSON outputs** are for structured data responses. Choose this form when the answer itself is data that your code will parse, such as fields extracted from an invoice.
- **Strict tool use** is for validated tool inputs. Choose this form when Claude calls your tools and the arguments must fit the tool's schema.

Your first need maps to JSON outputs and your second to strict tool use. Since January 29, 2026, structured outputs have been out of beta on the Claude API for Claude Sonnet 4.5, Claude Opus 4.5, and Claude Haiku 4.5.